**Our platform folks customized the SPIFFE ID template on our Idira SWA node group for Unix hosts. Can I still follow the usual Claude federation steps?**

Treat it as a special case and check Anthropic's guidance on special cases before starting the standard Workload Identity Federation (WIF) setup. That applies whenever Idira Secure Workload Access (SWA) SPIFFE IDs come from a custom template, and also when they include a pod or container name. To see whether yours differs, compare it with the default node group template for Unix hosts:

```text
spiffe://<trust-domain>/<node-group>/workload/<identifier>
```

If your node group uses this default, fill it in to get the SPIFFE ID that the Claude federation rule matches.